**So layered CLAUDE.md files will make Claude Code work on any codebase, however large or old?**

Not in every case. In its May 14, 2026 article "How Claude Code works in large codebases", Anthropic cautioned that even the hierarchical CLAUDE.md approach breaks down in some edge cases. That approach means a root context file for the big picture plus subdirectory files for local conventions. Anthropic gave two examples of where it falls short: codebases with hundreds of thousands of folders and millions of files, and legacy systems on non-git version control. It said at the time that future installments of the Claude Code at scale series would address those challenges.